**Linked billing for engineers who already know OAuth**

If you have implemented the authorization code flow with PKCE before, you know the shape of Linked billing, because that is the flow Claude Platform OAuth uses to link a customer's Claude organization to your app. Linked billing lets customers pay for your product's Claude usage through that organization. The service is in beta: endpoints, parameters, and behavior can change, and it might not be suitable for production use.

**Client registration.** Your product is registered with Anthropic as an OAuth app, created in the Claude Console by an Admin of your own Claude organization. The registration yields your client ID.

**Sending the user to approve.** Someone at the customer's company presses "Link your Claude organization" in your product. The browser passes the click to your back end, which responds with a redirect to Claude's approval page on `auth.claude.com`.

**Consent.** The person signs in there and sees your app's name, its logo, and what it asks for. Provided they have the Admin or Billing role in the customer's organization, they approve.

**Return trip.** `auth.claude.com` redirects the browser back carrying a one-time code, and the browser delivers the code to your back end.

**Code exchange.** Your back end sends the code to `auth.claude.com` and receives OAuth tokens plus the ID of the connection, which is the tie between the customer's organization and your app.

**Result.** From this point, Anthropic can bill the customer's organization for the requests your back end makes for that customer.